Finding job listings, reading a role's detailed description and requirements, and getting a direct job link are tasks that Claude can handle for a user through one marketplace integration. That integration is Indeed, listed in the Claude marketplace on claude.com, whose description opens with the words "Search and retrieve job listings, access detailed job descriptions and requirements, and provide direct job links to users."